The quick start in the Zoom plugin's `zoom-mcp` skill has four steps. First, export the token that the bundled connector expects:

```bash
export ZOOM_MCP_ACCESS_TOKEN="your_zoom_user_oauth_access_token"
```

Second, enable or restart the plugin so that Claude restarts the bundled MCP (Model Context Protocol) server definition. Third, verify discovery, which means checking that the client can see the server's tools. Fourth, run a first useful call:

```text
recordings_list
  userId: "me"
  from: "2026-03-01"
  to: "2026-03-06"
  page_size: 10
```